**A colleague told me that once Harvey is connected to Claude, I can run research questions against any knowledge source at all. Is that right?**

No, the research support is narrower than that. According to Harvey's listing in the Claude marketplace, the Harvey MCP server handles research questions "for select knowledge sources," so only certain ones are covered. Research is one of three kinds of work that the server supports. The other two are general legal inquiries and analysis over Vault projects. To see which knowledge sources are actually open to you, use the server's List Knowledge Sources tool.